Which situations count as errors for Claude's computer use tool? I'm writing the failure paths for a `computer_toolset_20260801` executor on the Claude API and would like to know how many result formats to support.

One format covers them. A `tool_result` with `is_error: true` reports a screenshot that couldn't be captured, coordinates that fall outside the display bounds, and an action that fails to run. Only the message changes, and it should say what went wrong. An out-of-bounds scroll might be reported like this, in wording of your choosing:

```json
{
  "type": "tool_result",
  "tool_use_id": "toolu_01Yc5h8UmZ2xNv4qA7bP9fRd",
  "toolset_name": "computer",
  "content": "Error: Scroll coordinate is outside the display bounds.",
  "is_error": true
}
```

Keep `"toolset_name": "computer"` on it in all three cases.